**Where do I get the Claude API skill, and is it Claude Code only?**

There are two places to get it. When Anthropic released the Claude API skill on April 29, 2026, it came bundled with Claude Code and was also published in the Anthropic skills repository at https://github.com/anthropics/skills/tree/main/skills/claude-api, that is, under `skills/claude-api` in `anthropics/skills`.

The Claude API skill is an open-source Agent Skill. Its job is to give Claude up-to-date reference material for building on two surfaces, the Messages API and Claude Managed Agents, and it covers eight languages. Claude Code users received it with the bundle, and anyone who wants to read the contents can find them in the GitHub repository.